Two things bother Yusuf, a systems programmer who has edited code in Vim for fifteen years, during his first week with Claude Code. The colors are hard to read against his pale terminal background, and his fingers keep reaching for Vim motions while he types prompts.

Both are handled by Claude Code's `/config` command. Yusuf runs it inside a session:

```
/config
```

There he sets light or dark mode, picking light to suit his background. For Vim keybindings, he opens `/config` → Editor mode. Should he want to change an individual key as well, that is the job of a different command, `/keybindings`, which remaps any key. The `/config` command is also where output styles such as Explanatory and Learning are set.